**Our shared wrapper library injects a custom `top_k` into every Claude API call. Will that be quietly ignored on Claude Sonnet 5?**

It will be rejected. Claude Sonnet 5 (`claude-sonnet-5`), launched on June 30, 2026, returned a 400 error for any request that set the sampling parameters `temperature`, `top_p` or `top_k` to a non-default value. Change the wrapper so it stops adding those values on calls to this model.

This was one of three behavior changes listed for migrating to Claude Sonnet 5. The other two concerned thinking: adaptive thinking became on by default, and manual extended thinking, `thinking: {type: "enabled", budget_tokens: N}`, was removed and also returned a 400 error.